**Q: Claude Code ran `robocopy` through PowerShell on my Windows machine and I got an error with exit code 3. Earlier `where.exe` showed `Error: Exit code 1`. Is my setup broken?**

Neither command failed. In Claude Code's PowerShell tool on Windows, several programs report ordinary results through nonzero exit codes that show up as errors:

- `where.exe` shows `Error: Exit code 1` when it finds no match.
- `fc.exe` and `diff.exe` show `Error: Exit code 1` when the files differ.
- `robocopy` exits with a code from 1 through 7 to report a result such as files copied.

Your exit code 3 falls inside that `robocopy` range. A copy that really failed exits with 8 or higher, so that is the threshold to check.